**Q: My users sometimes step away for lunch mid-conversation. Will a Claude API message thread still be there when they come back an hour later?**

No. A message thread expires 5 minutes after its last request, so a lunch break outlasts it by a wide margin. Separately, the thread is deleted within 1 hour of its last use. Message threads, announced by Anthropic in public beta on November 2, 2026, let requests after the first send only new messages and the previous response's ID. The two time limits to remember are 5 minutes to expiry, counted from the last request, and deletion within 1 hour, counted from the last use.